**My Compliance Access Key was made for one organization. When I ask for a sister organization's Security posture results I get 404, not a permissions error. Bug?**

That is expected. On the Compliance API endpoint `GET /v1/compliance/organizations/{organization_id}/security_posture`, a single-organization key can name only its own organization, and an ID outside its coverage returns 404 `not_found_error`. A key for the parent organization can name any linked organization.

Other bad values of `organization_id` produce the same 404:

- a value that is not a UUID
- an ID that names no organization, or a deleted one
- the parent organization's own ID
- an organization that belongs to a different parent

Use the `uuid` of a linked organization, as returned by List organizations.